An engineer building a news digest sees a confusing error. His request was refused partway through a run of web searches, so he resent the identical body on a fallback model with the credit code from the refusal. The Claude API answered with a 400 saying the token must be redeemed by continuing the partial response.

The code is the beta `fallback_credit_token`, returned in a refusal's `stop_details`. When that token is minted in the middle of a server-tool loop and the partial content was continuable, only the appended-assistant form can redeem it.

To fix the error, he retries with the same body plus one appended `assistant` message. It holds the partial text, trailing whitespace stripped from the final text block, and the paired server-tool blocks streamed before the refusal. The retry must happen within 5 minutes of the refusal.